After a Claude Enterprise organization successfully sets a plugin marketplace's default installation setting through the Claude API's Plugins API, it gets back a 200 response with the marketplace in the body. In an example response the fields are `id`, `created_at`, `default_installation_preference`, `last_sync_ended_at`, `last_sync_read_sha`, `name`, `owner` (`{"type": "organization"}`), `source` (`"directory"`), `sync_status` (`"success"`) and `type` (`"plugin_marketplace"`). This return value of the Update Plugin Marketplace endpoint is a `BetaPluginMarketplace` object.